Printed request logs cover the desk of a developer at an aquarium-supplies shop. He is comparing turn four with turn five by eye, looking for anything that his chat assistant quietly changed.

He cares because of preserved thinking on the Claude Messages API: a `thinking` block stays valid only while its prefix, meaning the `system` prompt, the `tools` and the messages before it, is unchanged.

The `claude-api` skill in Claude Code performs that comparison. He opens the repository that builds the requests and runs:

```text
/claude-api preserved-thinking-migration
```

In its Find step, the skill captures a few multi-turn sessions from his own integration, diffs consecutive requests, and lists each place where the code edits the prefix. Other steps send test requests and replays, which are billed at the model's normal rates; the skill states their cost and asks for approval first.